**Are the skills in Claude for Manufacturing a fixed set of one-off tasks?**

Not quite, on either count. The plugin's 17 skills cover sales, quality, operations, supply chain, design and setup, and only some of them handle a single task. Others run several tasks in order, which lets Claude carry a job through multiple steps until a person needs to review it.

The set isn't meant to be final either. Anthropic describes the skills as a starting point that organizations can build on to fit their specific operations, and at the launch on November 12, 2026 it said it planned to add new manufacturing skills over time.